**Q: Managed-agent session, no Excel open. Can the Earnings Reviewer plugin for Claude still output a workbook?**

Yes, through its xlsx-author skill. The plugin's Claude marketplace listing says that xlsx-author produces a .xlsx file on disk instead of driving a live Excel workbook. The listing calls this mode headless, meaning that the spreadsheet is written as a file without an open application being operated. The stated use case matches yours: managed-agent sessions with no open Office app. What you get from the skill is a saved .xlsx file, as opposed to changes made inside a running copy of Excel.